**Two places where details go missing**

After a client-side compaction, in which Claude Fable 5.1 summarizes the conversation so far, a constraint, a decision, or an exact value may be absent from the summary. The fix is to tell the model what to preserve. Detail can also slip in vision tasks, when Claude Fable 5.1 answers a question about a chart or a dense image and overlooks something. There the remedy is to supply tools that crop and zoom.